**Our pipeline generates its own infrastructure code and talks to the Admin API. Can we set up EFS storage without ever touching Anthropic's setup file?**

You can avoid running it, but you still have to get it. For Enterprise Frontier Safeguards (EFS, in beta) customer-owned storage on Amazon S3, resources built another way are acceptable only when they match that file, and the file comes from the Claude Console even for Admin API users.

An Organization Admin opens the Data retention page at platform.claude.com/data-controls/retention and selects **Organization** at the top. Next to the bucket you registered, they click **Finish setup** and stop at **Create in AWS**. The setup file and commands shown there already carry your values. Either run the file, or have your pipeline produce the same resources.